A valuation consultant is entering a company's cash movements and sees that it borrowed new money and also paid some back. Her template has a single debt row and three rows starting with Δ, and she wants to place everything correctly.

In the SEC Filings Data Extraction Reference, a file of the 3-statement-model skill in Anthropic's anthropics/financial-services repository, both proceeds from debt and repayments of debt map to Debt activity. The Δ rows hold changes: changes in accounts receivable go to ΔAR, changes in inventories to ΔInventory, and changes in accounts payable to ΔAP.

The remaining lines from the Consolidated Statements of Cash Flows map one to one. Net income becomes Net Income, Depreciation and amortization becomes D&A, Capital expenditures becomes CapEx, Proceeds from issuance of common stock becomes Equity Issuance, and Dividends paid becomes Dividends.